**`Annotated` and `Field` on tool parameters in the Python MCP SDK**

`Annotated` from `typing` and `Field` from Pydantic give a tool parameter its description and constraints in the Python SDK for the Model Context Protocol (MCP), version 2.4.0 or higher. The type comes first and the `Field(...)` call second. Constraints such as `min_length`, `max_length`, `ge` and `le` become part of the tool's input schema, and the SDK rejects a call that breaks them before your code runs. The weather server tutorial declares its parameters like this:

```python
state: Annotated[str, Field(min_length=2, max_length=2, description="Two-letter US state code (e.g. CA, NY)")]
latitude: Annotated[float, Field(ge=-90, le=90, description="Latitude of the location")]
```